`discovery`, `explicit_url`, and `inline` are the three JWKS source options for a federation issuer in Workload Identity Federation for the Claude API. They set how Anthropic gets the public keys (the JWKS, or key set) used to verify JWT signatures.

- `discovery` is the default and suits any provider that serves `/.well-known/openid-configuration` at its issuer URL.
- `explicit_url` points directly at a JWKS endpoint.
- `inline` uploads the key set, for issuers not reachable from the public internet, such as a private Kubernetes cluster.